The user settings for **Web search** and **Web fetch** in Claude Desktop on third-party (3P), which are **Default**, **Always ask** and **Blocked**, take effect at different moments. In an open chat or task in the Claude tab, a change applies from the user's next message. In an open Code session, a stricter value applies right away. A looser value waits while work still runs in that session, such as a background command. Before Claude Desktop 20.10192.0, the looser value waits until the Code session next starts.